# Code review: treating an MCP Registry listing as a safety check

A pull request for an internal catalog of Model Context Protocol servers adds this Python helper. The `status` argument is the value the catalog has stored for a server from the official MCP Registry (`registry.modelcontextprotocol.io`, in preview).

```python
def is_safe(status):
    return status != "deleted"
```

**Reviewer comments**

The comparison is reasonable. The registry marks a removed server by setting `status` to `"deleted"`, and the metadata stays accessible through the MCP Registry API, so fetching an entry successfully does not show that it is still listed. Checking the value is the correct way to notice a removal.

The name `is_safe` claims too much, for two reasons.

First, servers with security vulnerabilities are not removed. The registry stays open and pushes that moderation to subregistries, the downstream registries such as the GitHub MCP Registry. A vulnerable server passes this check.

Second, even removable content can pass. Malware is removed whatever the intentions behind it, but the registry guarantees nothing about moderation and tells consumers to assume minimal-to-no moderation. A server containing malware may be present simply because it has not been removed yet, and scraped data has to be handled with that in mind.

**Requested change**

```python
def is_removed_from_registry(status):
    return status == "deleted"
```

Use this function to filter out removed servers. Decide separately, through our own review, which of the remaining servers the catalog recommends.